Sessions in Claude Managed Agents (beta) are stateful resources, and their transcripts persist until you delete them. Managed Agents, including custom tools served from a self-hosted sandbox, is not eligible for zero data retention (ZDR). A single exception exists: self-hosted Managed Agents under Legacy ZDR. Self-hosting alone is not the exception, since the Legacy ZDR condition is part of it.